Sealed Safety Data from an Enterprise Frontier Safeguards (EFS) workspace on Claude Platform might go to Anthropic-managed storage until the workspace's bucket change has taken effect. For that reason, a company offering EFS to its customers confirms that the change took effect first, and sends real traffic to the workspace only after that check.